An IT administrator named Tom added a developer to a new Okta group ten minutes ago so she could charge her Claude Code work to either of two teams. She was signed in before the change, and nothing seems different on her side.

Tom's company uses Claude apps gateway on AWS, with Amazon Bedrock spend divided by team through application inference profiles. Letting one developer choose between two teams begins in the identity provider: she joins a group made for that pair, such as `team-platform-and-data`. The gateway does not see the new group for someone who is already signed in until her sign-in is renewed. She can run `/login` again in Claude Code, or wait for the gateway's next silent refresh. Tom also needs a policy for that group in `gateway.yaml`, listed above the single-team policies and allowing both teams' model ids.